A journal referee, curious about machine-written proofs, asks whether a first draft gets any adversarial reading or is simply polished for style.

The math-proof plugin's `siege` skill for Claude Code has a REFINE BRIEF for this. It runs as steps named refine_2, refine_3 and so on, in order, on the current draft in `proof.md`. The judge sub-agent is told to read the problem, its notes and the draft first, and to consult any result file by name when it needs one. Its job in each step is to "make proof.md strictly better." The brief names three means: re-deriving the weakest steps, hunting for errors as a hostile referee would, and using python3 to check every concrete computational claim that the judge relies on.